Which message wipes the reasoning? A developer adding a weather feature to a cycling-route planner on Claude Haiku 4.5 first blames the tool call, then traces one conversation sent to the Claude API:

```text
User:      What's the weather in Paris?
Assistant: [thinking 1] [tool_use]
User:      [tool_result, cache breakpoint]
Assistant: [thinking 2] [text]
User:      [text, cache breakpoint]
```

The last line is responsible. Claude Haiku 4.5 keeps thinking blocks, its reasoning, for the turn in progress only, and it strips earlier ones when a user message arrives that isn't a tool result. The third line returns the forecast as a `tool_result`, so it removes nothing. The rider's closing text message is what takes out both `[thinking 1]` and `[thinking 2]`.

The cache breakpoints mark content for prompt caching. For that final request, the cache misses from the position of `[thinking 1]`.